**Designed for teacher adaptation**

"Designed for teacher adaptation" is a criterion in the Output/Formatting (O) bucket of Anthropic's k12-teacher-skills rubrics. It says teacher-facing outputs should explicitly note which elements are non-negotiable and why. The elements given are curriculum sequence, grade-level demand and discourse structure. The aim is that teachers who want to adapt the materials have a principled basis for knowing what to preserve.